**Q: Setting up logging for Claude in Microsoft Foundry. What's worth saving from each response?**

From the HTTP headers, keep two identifiers: `request-id` and `apim-request-id`. The second one's prefix refers to Azure API Management. They exist for debugging and tracing, and when you contact support you should supply both, which helps teams locate and investigate the request across Anthropic's systems and Azure's.

The body follows the standard Claude API response format, so the `usage` object is there to record as well. Anthropic recommends logging your activity on at least a 30-day rolling basis, to understand usage patterns and investigate potential issues.